**I'm building a mock Claude Managed Agents stream for tests. What sequence should a successful turn with message previews emit?**

Open the turn with a single `session.status_running`. After that, on a turn that completes normally with `agent.message` previews (beta) enabled, every model request produces this order:

```text
span.model_request_start
event_start
event_delta      (once per text fragment)
agent.message    (buffered)
span.model_request_end
```

If your mock turn has several model requests, repeat that block for each one, but don't repeat `session.status_running`. The two span events bracket a request, and the preview plus its buffered message fall between them.

On a real connection these events are interleaved with the connection's other buffered events, so mix some in. A separate test should cover an errored or interrupted turn, where the buffered message might be missing while `span.model_request_end` still arrives.